Leila teaches an evening class on workplace automation and is preparing a handout on one chat-driven builder. She has grouped most of its tools under three headings and is left with a few that fit none of them. She wants the leftover group to be complete and correctly spelled.

Her subject is CodeWords, the Claude marketplace plugin with the tagline "Build AI agents and automations by chatting." Its service tools (such as `deploy_service`), workflow tools (such as `run_workflow`), and secret tools (such as `set_user_secret`) fill her three headings. Four tools remain: `consult_docs`, `search_templates`, `run_code`, and `todo_write`. Their names refer to consulting documentation, searching templates, running code, and writing a to-do list. Leila should keep `run_code` separate from `run_workflow` on the handout, because CodeWords lists them as two distinct tools.